**Key state, location and permissions behind a failed attach**

A key that is disabled, isn't single-Region, or sits in a different AWS account or region from the workspace will not attach. Missing permissions cause the same failure: whichever principal you signed in with has to hold `kms:Encrypt`, `kms:Decrypt`, and `kms:DescribeKey` on that key. Review both sets of conditions when attaching a customer-managed encryption key (CMEK) fails on Claude Platform on AWS.